# Pinning the chart: how each Kubernetes tool names a tunnel release

On Kubernetes, a Claude Enterprise MCP tunnel is deployed from a Helm chart that has both a version and a digest. Each deployment tool identifies that chart in its own way.

**Before any of them.** A new release begins with the upgrade procedure, which verifies the release and prepares it for deployment. An owner of a research preview tunnel in claude.ai reads the guidance on upgrading from research preview first. Such a tunnel is recognizable by its page: a **Beta** badge, a **Beta token**, or a missing **Connect tokens** section.

**Helm** takes the recorded version and digest in one reference, together with the full values file. Supplying `--reuse-values` risks keeping a route that was deleted.

```bash
helm upgrade mcp-tunnel \
  oci://us-docker.pkg.dev/anthropic-public-registry/charts/tunnel:<chart-version>@<chart-digest> \
  -n mcp-tunnel \
  -f values.yaml
```

**`kubectl apply` and Kustomize** use the same reference form, with the version and digest that were verified, but at render time. The command runs in the directory containing `values.yaml`, and its output is then deployed with `kubectl apply -f rendered.yaml` or through Kustomize.

```bash
helm template mcp-tunnel \
  oci://us-docker.pkg.dev/anthropic-public-registry/charts/tunnel:<chart-version>@<chart-digest> \
  -n mcp-tunnel \
  -f values.yaml > rendered.yaml
```

**Argo CD** splits by version. From 3.1 onward, the digest goes into the Application's `targetRevision`. Versions before 3.1 need an extra move: the verified chart is copied into a registry that the operator controls and that has immutable tags, and the Application is then given the chart's exact version. With either version, the chart setting changes only once the upgrade's checks have passed.